**Every sharing update on one of our artifacts lists the same `cagt_` IDs. Is someone re-granting agent access each time?**

The repetition doesn't show that. Identifiers beginning with `cagt_` are Claude agents, and on a `claude_artifact_sharing_updated` activity in the Compliance API feed (`GET /v1/compliance/activities`), `read_agent_ids` lists agents whose channel holds view access after the change while `write_agent_ids` lists those whose channel holds edit access. Both lists reflect the standing grants, so they are populated on every sharing update for an artifact shared with agents, whether or not an agent grant changed. To detect a real change, compare them with `previous_read_agent_ids` and `previous_write_agent_ids`, which show the state before. Each list is empty when there are none.